**The name is "taken" by a plugin my key created. Can I adopt it?**

*I resent a failed Create a plugin request and got `409 plugin_name_taken`. I figured matching ownership settles it.*

Ownership is only one of two tests in Claude Platform's Plugins API. If the response has a `details.plugin_id`, get that plugin and go on with it only when both hold:

1. It is yours: `created_by` is an `api_actor` with your key's `api_key_id`. Also compare `release_notes` if you don't know the ID or several runs share the key.
2. Its `created_at` is not earlier than your first attempt. Allow for a difference between your clock and the server's.

In any other case, including a response with no `details.plugin_id`, handle it as an ordinary `plugin_name_taken` error.